**Q: Claude Cowork's draft brief is decent, but it doesn't read like ours and I can't tell which parts to double-check. Any tips?**

There is a fix for each problem. For style, drop an example you like into the working folder, and Claude Cowork matches its structure and voice. For a vendor negotiation brief, that could be an earlier brief you were happy with. For review, add this phrase to your prompt:

```
flag anything you're not confident about
```

Asking Cowork to flag its uncertainty this way tells you where to look first when you go through the draft.